A moving company has an agent prepare crew assignments each morning. To guard against a runaway job, its developer wrote a watchdog script that estimates spend and tries to halt the agent past $20.

Claude Managed Agents (beta) can enforce that limit itself. A scheduled deployment, which starts agent sessions on a cron schedule, accepts an optional `budget` object when it is created or updated. The field is `Budget` in the C# and Go SDKs. Its shape is the same as a session budget:

```json
{
  "type": "limit",
  "max_list_cost": {"amount": "2000", "currency": "USD"}
}
```

The `amount` is a string in cents, so `"2000"` means $20. Each session the deployment starts gets its own copy of the cap and behaves like any other budgeted session: it pauses with `budget_reached` when its own list cost reaches the cap. The limit applies per run, not to the total across mornings.